Strategic planning with expert oversight is the stage of COBOL modernization where, according to Anthropic, human judgment becomes essential. COBOL engineers bring an understanding of regulatory requirements, business priorities, operational constraints and risk tolerance that AI cannot supply. The work is divided. AI suggests a prioritization based on the risks, dependencies and complexity it identified during analysis. The team reviews those recommendations, decides which components to modernize first, and defines the target architecture, code standards and integration requirements.